**Q: My material is scattered: a few PDFs, a CSV export, some plain text notes and things sitting in Google Drive. Can a Claude project work with all of that?**

Yes, all of those fit. A Claude project has a knowledge base, the collection of content that Claude uses as context, and you add to it by uploading PDFs, documents, CSVs or text files, or by connecting to Google Drive. Anything added there is used across all of your chats within that project. Suppose you're creating new brand guidelines for a client: upload their existing branded materials to the knowledge base, and Claude can reference them in any conversation you start in the project.